**Design note: an email-extraction step in a CI job**

*Goal.* A CI job sends sample emails to Claude with a raw JSON schema through structured outputs, the feature that makes the response match a schema supplied in the request.

*Endpoint and headers.* The job uses cURL against `https://api.anthropic.com/v1/messages`, with `content-type: application/json` and `anthropic-version: 2026-10-21`.

*Credentials.* On a developer's machine the prototype authenticated with the access token from the CLI sign-in:

```bash
-H "Authorization: Bearer $(ant auth print-credentials --access-token)"
```

The CI job is a workload, so it takes its token from Workload Identity Federation. A Developer API key is also accepted in place of the token.

*Model.* The job starts on `claude-opus-5-6`. Raw-schema structured outputs also work on the Opus models `claude-opus-5-5`, `claude-opus-5`, `claude-opus-4-8`, `claude-opus-4-7`, `claude-opus-4-6` and `claude-opus-4-5-20251101`, on the Sonnet models `claude-sonnet-5-6`, `claude-sonnet-5-5`, `claude-sonnet-5` and `claude-sonnet-4-6`, and on `claude-haiku-5-5` and `claude-haiku-4-5-20251001`. The remaining supported IDs are `claude-fable-5-2`, `claude-fable-5-1`, `claude-fable-5`, `claude-mythos-5-2`, `claude-mythos-5-1`, `claude-mythos-5` and `claude-mythos-preview`.

*Portability.* The first deployment targets the Claude API. The feature is equally stable on Microsoft Foundry, Claude Platform on AWS, Amazon Bedrock (bedrock-runtime included), and Claude Models on Google Cloud, whether Anthropic managed or Google managed.

*What is kept.* The feature's zero data retention (ZDR) eligibility is qualified, with restrictions for Covered Models. Prompts and outputs aren't stored, while the schema is cached for as long as 24 hours after it was last used. Should the job later add tools with `strict: true` (strict tool use), the same terms hold, because both features share a grammar pipeline.